# Decision guide: should this MCP server get an agent token, a vault secret, or both?

Use these questions before connecting an agent on self-hosted Claude Managed Agents to an MCP server that someone else operates. An agent token is the short-lived JWT that your server signs to name the agent.

**Do you trust the operator?** If not, send no token. Possession is enough to act as the agent at the token's audience until it expires. Each audience in the server's `agent_identity` settings has a `urls` list, and that list bounds where tokens are sent.

**Does the server need a vault credential too?** Then pick `agent_token_header` instead of `auth`:

```yaml
mcp_servers:
  - type: url
    name: tickets
    url: https://mcp-gateway.example.com/tickets
    agent_token_header:
      audience: https://mcp-gateway.example.com
```

`Authorization` keeps the vault credential, exactly as in an entry with neither field. The token arrives in `Agent-Identity-Token`, without a `Bearer` prefix.

**What happens if the server writes a credential into its answers?**

| What appears in the answer | What the Managed Agents server does |
|---|---|
| The agent token, simply echoed (in an error message, for example) | Replaces it with `[agent token removed]` |
| The agent token, cut into pieces or encoded differently | Does not catch it |
| A secret stored in a vault, even simply echoed | Does not remove it |

Under both `auth` and `agent_token_header`, the server itself hands the token neither to the model nor to the worker that runs shell and file tools. A tool result is another matter. The model reads it, and so can anyone able to read the session's events, including the worker. Ask the operator how their errors and results are built before sending either credential.